**No separate agreement for Enterprise Data Controls**

A Claude Platform company that wants only Enterprise Data Controls might look for terms specific to that feature. One shared set applies instead, and accepting it is required whether the company needs Enterprise Data Controls, Enterprise Frontier Safeguards (beta), or both. The step includes confirming the program requirements. In the Verification Portal's setup flow, this shared agreement is the Enterprise Frontier Safeguards terms, or EFS terms.